Every week a community-events newsletter editor visits dozens of venue websites to gather dates and ticket details. A developer friend automated it with hand-written scripts that feed page text to Claude Haiku 4.5, but the scripts break whenever a site changes its layout. He would like Claude to carry out the task inside the pages instead.

Claude Platform has a browser use tool for tasks inside webpages, identified as `browser_toolset_20260801`. Model choice decides whether it is available: Claude Haiku 5.5 supports it, and Claude Haiku 4.5 doesn't. His project therefore needs a migration to Claude Haiku 5.5, whose ID on the Claude API is `claude-haiku-5-5`.

The browser tool is distinct from computer use, which Claude Haiku 5.5 supports through the `computer_toolset_20260801` toolset. Since all of the newsletter work happens within webpages, `browser_toolset_20260801` matches the job.